Startup code for a Java service that answers questions about marathon registrations contains a block of hand-written lookups: one for the Google project, one for the workspace, one for credentials. A reviewer asks whether the SDK can do that itself.

For Claude Models on Google Cloud (Anthropic managed), the Claude API reached through a Google Cloud project, the Java SDK does it with `GoogleCloudBackend.fromEnv()`. That call reads Application Default Credentials, Google's mechanism for finding credentials, along with these environment variables:

* Project ID: `ANTHROPIC_GOOGLE_CLOUD_PROJECT`, then `GOOGLE_CLOUD_PROJECT`
* Workspace ID: `ANTHROPIC_GOOGLE_CLOUD_WORKSPACE_ID`
* Location: `ANTHROPIC_GOOGLE_CLOUD_LOCATION`, which defaults to `global` and should stay there
* Base URL: `ANTHROPIC_GOOGLE_CLOUD_BASE_URL`, derived from the other three when unset

A value passed at client creation, such as `.project()` or `.workspaceId()`, wins over the matching environment variable.